**Code review question: our handler ignores `stop_reason` and just renders whatever comes back. Does that need to change for Claude Haiku 5.5?**

Yes. Claude Haiku 5.5 runs safety classifiers that can decline a request, and a declined request is marked in the Messages API response by its stop reason:

```json
{ "stop_reason": "refusal" }
```

Your handler has to check for that value and treat it as its own case instead of rendering the response as a normal answer. Claude Haiku 5.5 has no server-side fallback, so the platform won't pass the declined request to another model for you. What happens next is up to your application. Handling `refusal` is a required migration step from Claude Haiku 4.5 and from the earlier Haiku models alike.